A contributor with an idea, a feature request or a design question about the Model Context Protocol (MCP) needs a place to raise it first. The project directs those conversations to the same server where working groups, interest groups and SDK developers coordinate in real time: the MCP Contributor Discord (discord.gg/modelcontextprotocol). The server is meant for people working on the protocol and its projects, and replies come on a best-effort basis.